**Here's my idea for doubling our Claude API throughput: send half the requests with `inference_geo: "us"` and half with `inference_geo: "global"`. Would it work?**

It wouldn't. Rate limits are shared across all `inference_geo` values, so both halves draw from one pool and your total allowance stays the same. A request marked `"us"` and a request marked `"global"` use up the same requests, input tokens, and output tokens per minute.

The SDK you use doesn't change this. The parameter is named `inferenceGeo` in Java and PHP and `InferenceGeo` in C# and Go. For more input throughput under your existing limits, use prompt caching, since tokens read from the cache don't count toward the default input tokens per minute limit.